Linking to a chat on claude.ai, reading its user's email address or checking a tag such as `{"cost_code": "CC-4410"}` requires only the metadata that the Compliance API returns for Claude Enterprise chats. The link is `href`, the address is `email_address` inside `user` (next to the user's `id`), and the tag sits in the `tags` object. The same record has `id` (`claude_chat_...`), `name`, `created_at`, `updated_at`, `deleted_at`, `model`, `organization_uuid` and a nullable `project_id`. These records are the entries of the `data` array in a List chats response.